The developer of a customer support bot for a furniture retailer expected the Amazon S3 bucket to empty out all at once, like a monthly reset. Instead, Anthropic's encrypted files leave the bucket gradually, and one seems to outlast its neighbors.

Both observations are consistent with how Enterprise Frontier Safeguards (EFS, in beta) handles Sealed Safety Data, its encrypted record of prompts, responses, and model reasoning. On Claude Platform with an S3 bucket, Anthropic deletes this data one object at a time. An object goes once all of its contents are past the retention period, which is up to 28 days after the request was sent. If any part of an object is still within that period, the object remains. Old versions and some objects also stay longer. The developer has no cleanup to configure.